**Q: If a user tries to delete a Claude.ai chat and it errors out, does that still come through as `claude_chat_deleted`?**

A failed request has its own type. In the Compliance API feed (`GET /v1/compliance/activities`), `claude_chat_deleted` (object `ClaudeChatDeleted`) means a Claude.ai chat conversation was deleted. It gives `claude_chat_id` for the conversation, such as "claude_chat_01HX...", and an optional `claude_project_id` for the project the chat belonged to, if any. When a request to delete a Claude.ai chat conversation fails, the activity is `claude_chat_deletion_failed` (object `ClaudeChatDeletionFailed`). Watch for both types if you want to see failed attempts alongside completed deletions.